**Deleting** on the Claude Console's list of storage destinations means the destination is unavailable for use. In Enterprise Frontier Safeguards (beta), a storage destination is a customer-owned Amazon S3 or Google Cloud Storage bucket, and this status indicates that Anthropic is finishing a delete of the destination. For Amazon S3, the Admin API counterpart is a `status.type` of `draining` with `removal_started` equal to `true`.